The secretary of a sports club holds a mixed list of edits to the club's bylaws: several wrong dates, a renamed sponsor, and a clause to restructure. She needs a sensible order for them. The docx skill in the resume-generator demo (anthropics/claude-agent-sdk-demos) has Claude apply tracked changes in batches of 3-10 related changes, which keeps debugging manageable, and it suggests several ways to organize those batches:

- By document section, as in "Batch 1: Section 2 amendments" or "Termination clause".
- By change type, as in "Batch 1: Date corrections" and "Batch 2: Party name changes".
- By complexity, starting with simple text replacements and then tackling complex structural changes.
- Sequentially or by proximity, as in "Batch 1: Pages 1-3" and "Batch 2: Pages 4-6".

For the bylaws, grouping by type collects the dates together, and ordering by complexity leaves the restructured clause for last.